Eighteen trailheads need fresh condition summaries every Friday for a hiking app. The developer's first idea is a script that saves eighteen nearly identical "trail scout" agents, one per trailhead, and attaches all of them to a lead agent.

One saved scout is enough in Claude Managed Agents (beta). The lead agent, known as the coordinator, keeps its roster of helpers in `multiagent.subagents.predefined_agents`. That list holds up to 20 entries, meaning 20 unique agents, and the coordinator may spawn multiple copies of each one. The roster counts kinds of helper, so the scout uses a single slot:

```python
multiagent={
    "type": "multiagent_20261001",
    "subagents": {"type": "enabled", "predefined_agents": [scout.id, weather.id]},
}
```

This Python block leaves 18 slots free for other specialists. A separate limit governs the copies: each runs in its own thread, and a session allows at most 25 child threads, idle ones included.